# Field Guide to Legacy Patterns in Claude Prompts

Instructions written to prop up an older Claude model often survive a migration. They are usually over-specific, and a newer model carries them out to the letter, which adds tool rounds and output without improving accuracy. The entries below give what Anthropic's support-desk evaluation found on Claude Opus 5, along with findings from a sample run of Claude Code's `/claude-api prompt-audit` command on a support-desk project.

**"Verify twice."** This one costs money. Deleting it lowered Claude Opus 5's cost per ticket.

**"Be maximally thorough."** This also costs money, and deleting it saved nearly as much.

**A mandatory step-by-step procedure.** In the sample run, a 6-step script paired with "investigate fully even when the ticket looks simple" pushed a simple package-tracking ticket to four tool calls.

**A hand-rolled scratchpad.** A `<scratchpad>` scaffold clashes with the model's own thinking, so the loss is in accuracy. Claude Opus 5 regained accuracy once it was removed.

**Contradictory rules.** These cost accuracy too, and removal restored it on Claude Opus 5. The sample prompt said on one line to confirm before every refund and on another to process every eligible refund immediately.

**A retired thinking setting.** Taking it out likewise restored accuracy on Claude Opus 5.

**Request code the model rejects.** The sample run flagged `budget_tokens`, which draws a 400 error from Claude Opus 5. The audit rated this an outage, while its other findings concerned quality.

**Where else to look.** These patterns tend to turn up in tool descriptions and skills as well as in prompts, so include both in an audit.